Domain for Anything by WeInc, a plugin in the Claude marketplace, lets users put two kinds of domain question to Claude in chat: "is this domain free?" and "is my domain working?". Asking whether a domain is free does not lead to a purchase in the conversation, because WeInc states that nothing is bought in the chat.